Users, named access groups, and authorized agents can all be members of a Claude Design project, and the Claude Compliance API tells them apart with the strings "account", "compartment", and "trusted_service" respectively. Whether `GET /v1/compliance/activities` reports a member being added (`design_project_member_added`), removed (`design_project_member_removed`), or given another role (`design_project_member_role_updated`), the kind of member is found in the same field, `principal_type`.